`view` is an optional query parameter on the Claude API's beta memory endpoints. It decides whether a `memory` or `memory_version` in the response includes its `content`. With `"basic"`, `content` is set to `null`; with `"full"`, `content` is populated. The default depends on the operation: retrieve operations default to `full`, while list, create and update operations default to `basic`. A Create a Memory response therefore shows `content: null` unless the request passes `view=full`.